**How an approved program gets from the organization to its members**

When Anthropic approves a Claude Enterprise organization for a verification program, it issues the resulting grant to the organization as a whole. Two links then connect the grant to individual people. First, the grant is attached to a role. Second, that role is given to groups of members. The role in the middle of this chain, on Claude Enterprise plans, is a custom role.